`adspirer-search-campaigns` and `adspirer-search-competitors` are two skills in the Adspirer Search Ads plugin for Claude. The first plans Google Ads or Microsoft Advertising campaigns from research and creates them in a paused state, with the user's approval. The second researches public competitor ads and messaging, working on domains that the user supplies.